**The OS keychain as the MCP Inspector's secret store**

The OS keychain is the secret store that most desktop installs of the MCP Inspector end up with. Unless `MCP_INSPECTOR_SECRET_STORE` has already picked a store, the Inspector probes for the keychain and uses it when the probe succeeds. On macOS that means Keychain, on Windows it means Credential Manager, and on Linux it means the Secret Service (libsecret, such as GNOME Keyring or KWallet). Entries are filed under the service name `mcp-inspector`, and they are still there after a restart.